**Q: My understanding is that Anthropic's Compliance API fetches artifact metadata by version ID, and that the content takes a second request. Have I got that right?**

You have. Both endpoints under `/v1/compliance/apps/artifacts` are keyed by `{artifact_version_id}`, so each request addresses one version of an artifact:

```
GET /v1/compliance/apps/artifacts/{artifact_version_id}
GET /v1/compliance/apps/artifacts/{artifact_version_id}/content
```

The first returns metadata for the artifact version and leaves out the content body. The second, with `/content` appended, downloads the content of that artifact version for compliance purposes.